`/comp-analysis` is the slash command for the compensation skill in Anthropic's HR plugin (anthropics/knowledge-work-plugins). Its usage line is:

```
/comp-analysis $ARGUMENTS
```

The argument hint is `"<role, level, or dataset>"`. According to the skill's description, it is triggered by phrases such as "what should we pay a [role]", "is this offer competitive" and "model this equity grant", or when a user uploads comp data to find outliers and retention risks.